## How to prepare a host for memory stores on a self-hosted Managed Agents worker

These steps apply to Claude Managed Agents sessions in a self-hosted environment that attach memory stores and are served by `EnvironmentWorker` from the Python, TypeScript or Go SDK. Self-hosted memory stores are unavailable on Claude Platform on AWS and on Claude Models on Google Cloud (Anthropic managed).

**1. Pick a POSIX machine.** Only Linux and macOS are supported. A case-sensitive filesystem is recommended.

**2. Create the parent directory before the worker starts**, and give it to the user that runs the worker:

```bash
sudo mkdir -p /mnt/memory && sudo chown "$USER" /mnt/memory
```

**3. Stop at the parent.** The subdirectory for each store belongs to the worker. It makes that directory when a session starts and removes it when the session ends. If anything is already at the path, the worker refuses the work item, so a pre-created `/mnt/memory/user-preferences/` blocks any session that attaches the "User Preferences" store.

**4. Plan for one session per store per host.** Two sessions that attach the same store need an identical path under `/mnt/memory/`, so they can't both mount it on one host at once. Running every session in its own sandbox, such as a fresh container per work item, removes the collision without further work.

**5. Keep scripts away from the marker.** Every store directory contains a file called `.anthropic-memory-store`. The worker won't sync a directory in which this marker has been deleted or changed, so exclude it from any cleanup or formatting job that touches `/mnt/memory/`.